The full viewer among the claude-api skill's eval report builders, `build-report.mjs`, already knows how to show the artifacts that eval cases consume or produce. Its prebuilt rendering covers input PDFs and images, computer-use screenshots, generated HTML, SVG and plots, and files the model wrote. A runner therefore writes no rendering code and only fills the attachment slot, the `attachments` array. This builder is not extracted with the skill and is usually absent, and the lite report renders none of these artifacts.